**When a widget copy becomes superseded**

The moment an MCP App widget knows of any newer copy of itself in the Claude conversation, it counts as superseded and redraws. To make that judgment it remembers what each sibling broadcast over the `BroadcastChannel`, filed under the sibling's instance ID, and re-evaluates the whole set with the comparison function `isYounger` whenever it accepts a message. The TypeScript structure holding those messages is a Map named `peers`:

```ts
peers.set(msg.instanceId, msg);
superseded = [...peers.values()].some(isYounger);
render();
```